Clerq MCP is a plugin that appears in the Claude marketplace on claude.com. Its listing sums it up in the tagline "AI-powered patent retrieval and analysis capabilities" and goes on to describe those capabilities as semantic. The stated audience is workflows driven by large language models (LLMs): the plugin supplies patent retrieval and patent analysis to the models running in those workflows.